In late March 2025, two sisters compared notes. Lena, who lived in Ohio and paid for Claude, could have it look things up online. Her sister, living abroad on the free plan, could not and asked why.

The launch terms for Claude's web search explain the difference. When Anthropic released the feature on March 20, 2025, it was available in feature preview for all paid Claude users in the United States. Both conditions mattered: a paid plan and a US location. Anthropic said at the time that support for users on the free plan and for more countries was coming soon. Lena met both conditions, while her sister met neither. The limits were later lifted: Anthropic's update of May 27, 2025 announced that web search was available globally on all Claude plans.